Compaction on Amazon Bedrock is in beta at the platform level, but that status does not extend safely to Claude Fable 5.2 or Claude Mythos 5.2. For these two models on Bedrock, Anthropic's docs have no listing under on-demand compaction, background compaction, keep-tail compaction or the tool runner compaction helper. An application that uses either model on Bedrock should be designed without counting on any of those four.